Because the later steps take away a customer's zero data retention (ZDR), a platform on Claude Platform pauses at a checkpoint before starting them. The situation is a customer who was marked when the platform held nothing but the ZDR terms and who now needs Enterprise Frontier Safeguards (EFS). Two things come first: completing the organization's setup, which includes the EFS terms, and getting the account team's confirmation that this customer can be marked for EFS. That confirmation is the checkpoint, and the platform waits for it.